**Checklist: when do I skip the tool runner?**

*Short list, please. Claude Messages API, custom tools.*

Write the manual agentic loop yourself, instead of using the SDK tool runner (beta), when the agent needs any of these:

1. Human-in-the-loop approval, where a person okays a call before it executes.
2. Custom logging.
3. Conditional execution of tool calls.
4. Async tools, meaning a slow tool call that is answered right away with `status: "running"`. The runner doesn't support them.

The first three are cases where the manual loop is the recommended choice, and the fourth is a missing capability in the runner. A custom-tool agent with none of these needs should default to the runner, which calls the API, runs your functions and feeds results back automatically.